Rebooting a VM or bare-metal host wipes tmpfs. That affects workloads calling the Claude API with Idira Secure Workload Access (SWA), because the directory where spiffe-helper writes the token, `cert_dir`, sits on tmpfs so the token stays off disk. The system service running `spiffe-helper -config helper.conf`, under the same user as the workload, has to create that directory at startup. The systemd settings for this are `RuntimeDirectory=swa-agent/anthropic` and `RuntimeDirectoryMode=0700`.